Which custom string ended Claude's output? When a Messages API request lists several in `stop_sequences` and Claude emits one, `stop_reason` comes back as `"stop_sequence"`, and the response field of the same name shows the one that fired. This Python SDK example prints it:

```python
client = anthropic.Anthropic()

response = client.messages.create(
    model="claude-opus-5-6",
    max_tokens=1024,
    stop_sequences=["END", "STOP"],
    messages=[{"role": "user", "content": "Generate text until you say END"}],
)
if response.stop_reason == "stop_sequence":
    print(response.stop_sequence)
```